The destination check in the `is-this-a-problem` skill (product-legal plugin, anthropics/claude-for-legal) runs before any output is produced. If the user has named a destination, such as a channel, distribution list, counterparty or "everyone", the skill has Claude ask whether it lies inside the privilege circle. According to the skill, public channels, company-wide lists, counterparties or opposing counsel, vendors, and clients (for work product) waive the protection. For a destination that looks outside the circle, Claude is to flag it and offer a privileged version for legal only, a sanitized version for the broader channel, or both.